# Troubleshooting: Claude Code starts in Manual mode when you expected something else

**Symptom.** A new terminal session prompts before edits and shell commands, which is Manual mode (`default`), although you expected auto mode or `bypassPermissions`.

**Check 1: what takes priority.** Claude Code uses the first of three inputs that applies. The `--permission-mode` flag or `--dangerously-skip-permissions` comes first, `permissions.defaultMode` in a settings file comes second, and the built-in default comes last. A flag on your launch command therefore overrides a settings file. This order doesn't cover conversations that the VS Code extension starts, because the extension has its own list.

**Check 2: which file holds the setting.** The values `"auto"` and `"bypassPermissions"` have no effect in a project's `.claude/settings.json` or `.claude/settings.local.json`. When one of those files says `"bypassPermissions"` and `defaultMode` is set in no other settings file, Manual is where the session begins. For a single auto session, pass the flag:

```bash
claude --permission-mode auto
```

**Check 3: your version.** If you rely on the built-in `auto` default, it can't apply below v2.1.228 on macOS, Linux, and WSL, or below v2.1.233 on native Windows. Those older versions default to Manual.

**Check 4: whether auto mode is available.** Even when the flag, a settings file, or the built-in default selects `auto`, Claude Code falls back to Manual if the session can't use it. That happens when the session misses the availability requirements, for example because a settings file turns auto mode off or the model doesn't support it. It also happens when Anthropic has temporarily turned auto mode off server-side.